A graduate student's script forwards the same comparison question to two separate indexes, though each index holds only one company's filing. She has been hand-writing a narrower question per company and wants to drop that step.

In the Claude Cookbook's LlamaIndex ReAct agent tutorial (March 2, 2024, Python, LLM set to Claude Opus 5.5), the ReAct agent, which reasons before each tool call, wrote the narrower questions itself. Given "Compare and contrast the revenue growth of Uber and Lyft in 2021, then give an analysis" through `agent.chat()`, it did not pass that sentence on verbatim. The recorded trace shows one sub-question for each company's 10-K query engine tool:

```
Action: lyft_10k
Action Input: {"input": "What was Lyft's revenue growth in dollars and percentage in 2021 compared to 2020?"}

Action: uber_10k
Action Input: {"input": "What was Uber's revenue growth in dollars and percentage in 2021 compared to 2020?"}
```

Both sub-questions asked for the same measures.